Organizations can carry compliance markers, such as the one recording a HIPAA configuration, and the Compliance API calls a marker of this kind a taint. Putting a marker on an organization is logged in the activity feed as `org_taint_added`. Taking one off is logged as `org_taint_removed`. To list only additions, filter the endpoint by type:

```
GET /v1/compliance/activities?activity_types[]=org_taint_added
```